Next quarter, an insurance-quote chatbot will move from calling Anthropic directly to running through the company's AWS account. The tech lead plans to send Claude request traces to the team's monitoring tool and wants to know whether that capability is experimental, and whether it exists after the move.

OpenTelemetry export, which sends a span for each model request and tool use to an observability platform, is a stable feature rather than a beta. It has stable status on three platforms:

- Claude API
- Claude Platform on AWS
- Claude Models on Google Cloud (Anthropic managed)

The lead can therefore plan on it both before and after the migration. Access differs a little by platform: on Claude Platform on AWS, the Claude Console, where destinations for the spans are added, is reached by signing in through the AWS Console.